Getting from seed topics to a prioritized set of page opportunities, with keywords filtered by intent and relevance along the way, is a workflow planned around the Semrush Keyword Magic Tool. In the Claude marketplace plugin Semrush Skills - Automations.app, the listing attaches this work to the skill `semrush-keyword-research`.